Monte Carlo's MCP (Model Context Protocol) server, a data & AI observability integration in the Claude marketplace, lists four tools that deal with alerts:

```
getAlerts
updateAlert
setAlertOwner
createOrUpdateAlertComment
```

Going by the names, one retrieves alerts, one updates an alert, one sets an alert's owner, and one creates or updates a comment on an alert. Querying alerts is among the capabilities that the marketplace listing claims for the server.